An app that targets several platforms with the Zoom Meeting SDK has to account for controllers that exist only on Windows, such as the one for webinar Q&A. The advice in the singleton hierarchy guide of the partner-built Zoom plugin (Anthropic's knowledge-work-plugins repository) is to wrap any access to those Windows-only controllers in `#if defined(WIN32)` guards when developing cross-platform apps. In this example, `meetingService` is the app's `IMeetingService` pointer.

```cpp
#if defined(WIN32)
IMeetingQAController* qaCtrl = meetingService->GetMeetingQAController();
#endif
```